Wen administers servers and runs everything inside tmux. Some time ago, Claude Code showed him a notice saying that scrolling with the mouse wheel in fullscreen required a tmux setting, so he added this line to his configuration purely for that reason:

```text
set -g mouse on
```

On a new machine he skipped the line, saw no notice, and found that scrolling worked anyway. That is expected. Claude Code 2.1.326 (November 16, 2026) removed the tmux notice that said the mouse wheel needs `set -g mouse on` in fullscreen, because the wheel scrolls without it. Wen does not have to add the setting to scroll Claude Code in fullscreen under tmux. On his older machines, he can keep the line only if he wants it for some other purpose of his own.